Every playlist that a music curation app creates comes out untitled and trackless. The cause turns out to be timing: the app streams Claude's response and runs its playlist tool as soon as the tool call first appears.

At that moment there are no arguments to read. When a `tool_use` content block streams from the Claude Messages API, the opening `content_block_start` event contains `input: {}`. That empty object is only a placeholder. The real title and track list follow as a series of `input_json_delta` events, and each one carries a string fragment in `partial_json`.

The fix is to stop reading `input` from the start event. The app concatenates the `partial_json` fragments in order and parses the result when the block closes at `content_block_stop`. If the tool sets `eager_input_streaming` (fine-grained tool streaming, which skips server-side validation), the parse must be guarded because the JSON might be invalid.